**Task commands that ignore the PAC rules**

On a macOS or Windows device with a proxy auto-configuration (PAC) script, commands such as `curl` in a Claude Desktop on 3P task may go out directly, or through a proxy server that is also listed in the OS proxy settings. That behavior is what follows when a file is missing: the one the app fetches at sandbox start from the script address in the OS settings. The file is the sandboxed shell's own copy of the PAC script.